**Q: Which preprocessor defines should a Zoom Meeting SDK project have in Visual Studio? I only have `UNICODE` set so far.**

The Visual Studio template in the Meeting SDK Windows reference, a file in the partner-built Zoom plugin for Claude in Anthropic's knowledge-work-plugins repository, lists six entries under C/C++ → Preprocessor → Preprocessor Definitions:

```
WIN32
_DEBUG (for Debug config)
_CONSOLE
_UNICODE
UNICODE
%(PreprocessorDefinitions)
```

Both `_UNICODE` and `UNICODE` appear, so you are missing the underscore form along with `WIN32`, `_CONSOLE` and `%(PreprocessorDefinitions)`. The parenthetical after `_DEBUG` is a note: that definition is for the Debug configuration. The template assumes a C++ Console Application project.